A crossword-construction tool set its output cap too low, and Claude stopped partway through reasoning about a grid. The developer's instinct is to throw away the conversation. She also has a habit of typing notes like "(reasoning hidden)" into blank reasoning entries, hoping Claude will read them next turn.

The conversation can continue. The Claude API accepts a thinking block that `max_tokens` cut off when a `user` message follows it. She can keep the truncated assistant message as it came and add a user message after it. The follow-up matters, because a request that ends with a thinking block returns a 400 error.

Her notes do nothing. Text added to an empty thinking block is ignored: it raises no error and carries no instruction. Editing a run of blocks in other ways, such as reordering or dropping part of it, gets a 400 error.